The same-call rule in `/claude-api hillclimb` ties a case's transcript to its score: both must originate from one model call. The flow improves a Claude-powered app by reading eval failures and changing the codebase, so the transcript being read has to be the sample that was graded. What the rule forbids is running the model a separate time just to collect a transcript while the grade is computed on a different sample.